**Hiding a value from Anthropic's check while the host still receives it**

When a destination host needs a header or query value but the check (the description sent to Anthropic before forwarding) shouldn't carry it, use redaction on the Claude Tag self-hosted Agent Proxy, in public beta. The check then shows `redacted-by-agent-proxy`, while the host and any request hook installed on the proxy's machine see the true value. Paths and relayed GitHub traffic fall outside these settings, and query values are redacted on a best-effort basis. If the host is Anthropic's own, Anthropic or the site's provider receives the real values, because redaction leaves forwarded requests as they were.